**Q: In an evaluator-optimizer setup with Claude, I assumed a failed check just ends the run. Is the review a one-time pass/fail?**

It's a loop rather than a single check. In the evaluator-optimizer workflow pattern, used when building with the Claude API, a producer creates output from the input and a grader evaluates it against some criteria. When the grader doesn't accept a submission, feedback goes back to the producer for improvement, and the producer submits again. The cycle repeats until the grader accepts the output. So each submission has two possible paths: feedback returns to the producer, or the accepted result moves on as the workflow's output.